**Getting watermarked text from a bare-bones request**

*Beginner question, sorry. My Claude API call is about as plain as it gets, no special options. Am I missing a step to get Anthropic's watermark on the text?*

You aren't missing anything. Text generated by a supported Claude model carries Anthropic's text watermark, and you don't have to alter the request to receive it. A plain request is a good fit here, because the caveat concerns options you might add later.

On Claude Opus 4.6, Claude Sonnet 4.6, Claude Opus 4.5, Claude Sonnet 4.5, Claude Haiku 4.5, and Claude Opus 3, giving the sampling parameters `temperature`, `top_p`, or `top_k` a non-default value might leave the output unwatermarked. The support article [How Claude marks AI-generated content](https://support.claude.com/en/articles/16266773-how-claude-marks-ai-generated-content) shows which models and platforms are supported.